# The ReAct Loop in LlamaIndex Agents Built on Claude

A ReAct agent completes a task by alternating reasoning with tool calls. The Claude Cookbook's "ReAct agent" notebook, dated March 2, 2024, builds such agents in Python with LlamaIndex and Claude, first over simple calculator functions and then over QueryEngine tools that perform RAG.

The loop has four named parts. In the **Thought** the model states what it needs to do. The **Action** is the name of one tool, and the **Action Input** holds that tool's kwargs. The **Observation** is the tool's response, which comes back to the model. These parts repeat until there is enough information to answer.

LlamaIndex's ReAct system prompt sets rules on this format. Output always opens with a Thought, and Action Input is to be valid JSON, meaning double quotes rather than single quotes. The loop closes in exactly one of two ways:

```
Thought: I can answer without using any more tools.
Answer: [your answer here]
```

```
Thought: I cannot answer the question with the provided tools.
Answer: Sorry, I cannot answer your query.
```

The calculator case shows the first ending. In that notebook, where the LLM is set to Claude Opus 5.5 (`claude-opus-5-5`) and the tools are `multiply` and `add`, the agent was asked for 20+(2*4). Its first Action was `multiply` with a=2 and b=4, which produced the Observation 8. Its second was `add` with a=20 and b=8, which produced 28. With no further tool needed, it answered that 20+(2*4) equals 28.